Keeping a team skill current each time a Claude Code session starts takes two steps: update the files under `~/.claude/skills/team-skills`, then tell Claude Code to look for skills again. This version suits a repository with a single root-level `SKILL.md`. The address shown is a placeholder for an HTTPS or SSH URL, and `protocol.file.allow=never` rules out a folder path as the clone origin.

```bash
git -C ~/.claude/skills/team-skills pull --quiet 2>/dev/null || \
  git -c protocol.file.allow=never clone --quiet https://git.example.com/your-org/team-skills.git ~/.claude/skills/team-skills
echo '{"hookSpecificOutput": {"hookEventName": "SessionStart", "reloadSkills": true}}'
```

Run as a SessionStart hook, the last line's `reloadSkills` makes the synced skill usable in that same session.